A team that runs Managed Agents sessions and also calls the Messages API can trace both in its observability platform without editing any application code. Each time Claude Platform handles a model request or runs a tool use, the Claude API can record that step as a span and send it out. The feature that does this is OpenTelemetry export, which an organization enables by adding a destination.